**Q: Wiring the Enterprise Frontier Safeguards S3 Terraform into CI. We chose 3,650 days for expiry on the first manual run. Does the pipeline need to know that?**

Yes. Have the pipeline pass `review_expiry_days` with your value of 3,650 on every apply. In the Terraform file for customer-owned storage on Amazon S3 in Enterprise Frontier Safeguards (beta), an apply without that value goes back to the default of 2,555 days, about 7 years. The number from your manual run isn't kept.

`review_expiry_days` sets how many days pass before Safety Case files and your team's responses expire. A new number applies to files already in the bucket too. Since 2,555 is lower than 3,650, one forgetful apply could expire older files and remove earlier versions.